**Q: My plan is to build an AI notetaker that joins Zoom calls on its own using the Meeting SDK, since it has AI Companion hooks. That's the right tool, isn't it?**

It isn't. The Meeting SDK AI Companion reference in the partner-built Zoom plugin for Claude, part of Anthropic's knowledge-work-plugins repository, warns that "The Meeting SDK is for human use cases only. It does NOT support bots or AI notetakers." The AI Companion controllers let an app with human participants check status and available features. For bot or automated AI processing, the reference says to use rtms instead, and it lists rtms as the route to real-time transcript access.